ServiceNow and Zendesk serve as examples of IT service management (ITSM) tools, Asana, Jira and monday.com of project trackers, and Notion and Confluence of knowledge bases. Slack and Teams stand for chat, Google Calendar and Microsoft 365 for calendar, and Gmail and Microsoft 365 for email. These six categories of MCP (Model Context Protocol) integrations appear in the README of Anthropic's Operations plugin in anthropics/knowledge-work-plugins, which refers readers to CONNECTORS.md for every supported integration.